**SlashCommand tool and Claude Code 1.0.123**

The SlashCommand tool, added in Claude Code 1.0.123, enables Claude to invoke a user's slash commands. That release also moved `--debug` logging to a file so it can be tailed and filtered easily. Bash permission rules began supporting output redirections when matching, so the rule on the first line below matches the command on the second:

```
Bash(python:*)
python script.py > output.txt
```